`g_main_loop_run` is the GLib call that keeps the Zoom plugin's Video SDK Linux example bot alive after it joins a session. It blocks, and Zoom Video SDK events dispatch on the thread that called it. The example in anthropics/knowledge-work-plugins creates the loop, adds a timeout that checks whether the bot should stop, runs the loop, and releases it afterward:

```cpp
g_loop = g_main_loop_new(NULL, FALSE);
g_timeout_add(100, glib_timeout_callback, delegate);
g_main_loop_run(g_loop);  // Blocks here, SDK events dispatch on this thread
g_main_loop_unref(g_loop);
```